When a cloud session has lost a folder after a rename or move and no prompt is offered, the remedy is manual: connect the folder to the session again, choosing it at the place where it now sits. Until then it is out of Claude's reach. The prompt can be absent even on macOS 14 or later, because Claude Desktop's renamed-folder prompt requires certainty that it has found the same folder and the ability to display each location completely.